**How does the dsar-response skill in claude-for-legal confirm that the person asking for their data is who they say they are?**

The dsar-response skill, part of the privacy-legal plugin in Anthropic's claude-for-legal repository, handles this in Step 2 of a Data Subject Access Request (DSAR). It follows the method your team set in `~/.claude/plugins/config/claude-for-legal/privacy-legal/CLAUDE.md`, and it names three common approaches. A request made from within an authenticated, logged-in session confirms identity. A request from an email address on file is usually sufficient for low-risk requests. High-value accounts and deletion requests call for additional verification, such as a challenge question, phone verification or an ID document.